# Worked example: Claude Code on Bedrock behind a proxy

A platform engineer runs Claude Code on Bedrock with a pinned default Opus model, and all API traffic passes through a company proxy. Four problems come up, and releases from March 2026 address each one.

**Problem 1: effort and thinking capabilities are detected incorrectly for the pinned model.** Version 2.1.84 (March 26, 2026) added `ANTHROPIC_DEFAULT_{OPUS,SONNET,HAIKU}_MODEL_SUPPORTS` environment variables to override effort/thinking capability detection for pinned default models on the third-party platforms Bedrock, Vertex and Foundry. The braces stand for three variables, so the engineer uses `ANTHROPIC_DEFAULT_OPUS_MODEL_SUPPORTS`. The same release added `_MODEL_NAME` and `_DESCRIPTION` variants, which customize the label in the `/model` picker.

**Problem 2: the streaming idle threshold does not suit the setup.** Claude Code has a streaming idle watchdog with a default threshold of 90 seconds. Version 2.1.84 made the threshold configurable through `CLAUDE_STREAM_IDLE_TIMEOUT_MS`.

**Problem 3: timeouts are hard to trace, and proxy logs mix sessions together.** The `x-client-request-id` header, added to API requests in 2.1.84, exists for debugging timeouts. Version 2.1.86 (March 27, 2026) added `X-Claude-Code-Session-Id`, which lets the proxy aggregate requests by session with no body parsing.

**Problem 4: token use is higher than the team would like.** Version 2.1.86 removed dynamic content from tool descriptions, which improved the prompt cache hit rate for Bedrock, Vertex and Foundry users. It also gave the Read tool a compact line-number format with deduplication of unchanged re-reads, and it stopped JSON-escaping the raw string content of `@`-mentioned files.

The engineer sets 2.1.86 as the team's minimum version, since it includes all of these changes.